About 30% off the cost of a coding attempt, for three to four points of pass rate, is what delegation gave in Anthropic's internal benchmark on Claude Managed Agents. Against Claude Opus 5.5 alone at `medium` effort, one setup cost $3.27 USD and passed 67.9% (32% less, 4.2 points fewer); it used a 113-word delegation system prompt. The setup without that prompt cost $3.35 USD and passed 68.8% (30% less, 3.3 fewer). Both paired Claude Opus 5.5 as orchestrator with Claude Haiku 5.5 subagents, all at `medium`.